The file `viewer.html.gz`, used by the `ant` CLI for the Claude Platform, is a prebuilt build of the Console session viewer. The anthropics/anthropic-cli repository vendors it, meaning that it keeps a copy of the built file, and treats it as an opaque artifact: the viewer's source is not part of that repository. The file is stored gzipped and is embedded into the `ant` binary as-is.